ANSI escape codes let a Claude Code status line script output colored text. The status line is the bar at the bottom of the interface that displays whatever your configured shell script prints, and the script can include these codes in its output. The following code selects green:

```text
\033[32m
```

Colors work only if the terminal supports ANSI escape codes.